Transcripts that stay stored until someone deletes them are a consequence of sessions being stateful resources, and that is how sessions (running agent instances) work in Claude Managed Agents, Anthropic's beta agent harness. For the same reason, Zero Data Retention, abbreviated ZDR, does not cover the product in general. The only case that qualifies is a self-hosted deployment of the Managed Agents service under Legacy ZDR.